**Making a fair side-by-side test of current Claude models**

*I'm running identical prompts through four Claude models with no optional settings. That's apples to apples, right? Also, an older model in my comparison chart has no effort default at all. Typo?*

Your test has one hidden difference. Effort is the parameter that steers how much a model thinks, and its default on the Claude API is not uniform. Claude Fable 5.2 defaults to `high`, while Claude Opus 5.6, Claude Sonnet 5.6 and Claude Haiku 5.5 default to `medium`. To compare them at the same level, set effort explicitly on every request.

The blank is meaningful. A model listed with no default effort value does not support the effort parameter.